**Removing cells and genes in a custom single-cell QC workflow**

Genes are filtered by detection with `filter_genes(adata, min_cells=20, min_counts=None, inplace=True)`, whose `min_cells` default is 20. Cells are filtered through a boolean mask with `filter_cells(adata, mask, inplace=False)`, and its `inplace` default of `False` differs from the gene function's `True`. Summary statistics are printed by `print_qc_summary(adata, label='')`. These functions operate on AnnData objects and come from `qc_core.py`, part of Anthropic's single-cell-rna-qc skill in the Bio-Research plugin (anthropics/knowledge-work-plugins).